**"Available on select models": selected how?**

*I read that Claude's token counting only works on select models. Is there one fixed list, or does it vary?*

It varies with the platform you call. Token counting, which estimates a message's input tokens before you send it to Claude, covers all models for the Messages API on six platforms: the Claude API, Amazon Bedrock, Claude Platform on AWS, Microsoft Foundry, and both the Anthropic managed and Google managed versions of Claude Models on Google Cloud.

The short list belongs to Amazon Bedrock (bedrock-runtime). Four models are supported there: Claude Opus 4.6, Claude Opus 4.5, Claude Sonnet 4.6 and Claude Haiku 4.5, all through Amazon Bedrock's `CountTokens` API. Managed Agents has no token counting.